An associate at a small advisory firm prints a valuation workbook for a client meeting and finds a wall of numbers with nothing marking where one block ends and the next begins. She wonders whether lines around the blocks are decoration or a requirement.

The dcf-model skill treats them as a requirement. The skill is a set of instructions for Claude in the model-builder plugin of Anthropic's financial-services GitHub repository, and it covers building discounted cash flow (DCF) models in Excel. It says borders are mandatory because "models without professional borders are not client-ready."

It uses three weights: thick at 1.5pt around major sections, medium at 1pt between sub-sections, and thin at 0.5pt around data tables. Individual cells within tables get no borders, so that the tables stay clean and scannable.